While tidying configuration files, a university lab's research engineer deletes a line that looked redundant: the one keeping Claude off in the lab's social channel. She assumes that saying nothing means off.

That assumption is wrong for the `anthropic_beta_claude_tag_slack_channel` resource of the Anthropic Terraform provider (public beta), which manages a Slack channel set up for Claude Tag. When `enabled` is left out of `settings`, or removed from it, Terraform clears the stored value, and the channel inherits the setting instead. Claude is on when nothing sets `enabled`, so clearing a stored `false` can turn Claude on.

Keeping Claude off takes an explicit value, so she restores the line:

```terraform
settings = {
  enabled = false
}
```

The same clearing happens on the first apply to a channel that was already set up, and the plan does not list it. Importing the channel and running a plan first shows what is stored.